Astronomer Data Agents offers a guided migration path from Apache Airflow 2 to Airflow 3. According to the plugin's listing in the Claude marketplace, this path is powered by automated Ruff linting rules. The listing places the migration among the plugin's key capabilities and suggests the prompt "Migrate my Airflow 2 DAGs to Airflow 3" as one to try.